**A note to a new teammate about the history we send to Claude Opus 5.6**

Welcome. Before you touch our Messages API client, you should know why its history code looks so rigid.

Thinking is on for every Claude Opus 5.6 request, so responses can contain `thinking` blocks, which we return on later turns. Each returned block is bound to what preceded it. The Claude API runs a prefix check confirming that three things match what they were earlier: the `system` prompt, the `tools`, and the messages ahead of the block. (Ruby spells the first field `system_`; C# and Go use `System` and `Tools`.) New content may therefore go only at the end of a conversation, which is what "append-only" means.

You will be tempted to tidy the history. Please leave it alone. An empty `thinking` block looks useless, yet it has to go back. So does a progress update, the kind of `thinking` block that holds text written between tool calls. Every one returns in the position where it first appeared, with no filtering and no reordering.

Failures look different depending on how the request travels. An ordinary request that fails the check is rejected by default with a 400 error saying the block is "bound to a different conversation". An item in Message Batches gets no error by default; the API can drop the failing blocks instead. A batch that finishes cleanly therefore doesn't prove that our history code is correct.

One service here doesn't build its own history at all. When a product such as the Claude Agent SDK manages the conversation, the first job is finding out whether the prefix check affects that setup, so start there before changing that service.